An e-commerce team has a hand-written HTTP client that fails when it lists agents on the Claude API, while the same call from the terminal succeeds. The developer suspects her client's version and credential headers and wants a known-good request to compare against.

The `ant` CLI's `--debug` flag prints the exact headers a command sends. For the beta agents resource:

```bash
ant --debug beta:agents list
```

The documented output includes:

```text
GET /v1/agents HTTP/1.1
Host: api.anthropic.com
Anthropic-Beta: managed-agents-2026-04-01
Anthropic-Version: 2026-10-21
Authorization: Bearer <REDACTED>
```

In that trace the CLI sets the version header to `Anthropic-Version: 2026-10-21`. It authenticates with a Bearer credential in the `Authorization` header, which is where the CLI sends the API key; the value is redacted when printed. She can run the command on her own machine and check her client's headers against the result line by line.